Which key is in use, where is the request going, and how many resources will appear? All three answers are on screen before you approve anything in an interactive terminal. You see the credentials, for example `API key (ANTHROPIC_API_KEY)`, the host, for example `api.anthropic.com`, and the organization and workspace. Below them come a row for each file, such as `+ ./agents/summarizer.md  create`, and a count, such as `+ 1 to create`. This output is the plan of `ant apply`, the `ant` CLI command (1.30.0 or later) for Claude API resources, and it pauses at `Apply these changes? (y)es / (n)o / (d)etails`.